**Order of precedence among lapsed `state` values**

`state` holds one value per Security posture attestation in the Claude Compliance API response. If several reasons put the attestation out of effect, the earliest match in this order is reported:

1. `check_passing`: the check passes, so there is no risk to accept.
2. `setting_changed`: the check fails on a value other than the one whose risk was accepted, or the accepted risk was already recorded as ended.
3. `review_due`: the end date has come.